**Q: I ran across Anthropic's "Tool evaluation" recipe in the Claude Cookbook. What does the report show me for each test question?**

The recipe, published September 10, 2025, has agents independently run tasks from an evaluation file, and its report gives every task its own entry. The entry lists these fields in order:

- **Prompt**: the task given to the agent
- **Ground Truth Response**: the expected answer
- **Actual Response**: what the agent answered
- **Correct**: a mark such as ✅
- **Duration**: the time in seconds, such as `19.65s`
- **Tool Calls**: the calls made per tool

After those fields come the agent's **Summary**, which explains the steps it took, and its **Feedback**, which critiques the tools it was given. The recipe's Python evaluation prompt asks the agent to write these in `<summary>` and `<feedback>` tags.